**Four mistaken assumptions about Security posture activities in the Compliance API Activity Feed**

The Activity Feed of Anthropic's Compliance API is read with `GET /v1/compliance/activities`. For organizations that have Security posture activities, it records an `org_security_control_attestation_updated` activity when an attestation is made or changed. An attestation is a person's recorded statement about a security control, which is one recommended setting or practice.

**"These activities need a separate integration."** They do not. A reader that pulls the whole feed is receiving them already, provided none of its requests carries a filter that excludes them.

**"Our `activity_types[]` filter is harmless."** That depends on its contents. If the list of types omits `org_security_control_attestation_updated`, no Security posture activity comes back. Inspect the filter before concluding that nobody has attested to anything.

**"An unknown value means a bad record."** A handler should forward an activity whose `type` it has never seen, and it should treat unfamiliar field values the same way. A parser written without Security posture in mind may not know a `status` of `accepted_risk`, and the activity still belongs in your security information and event management (SIEM) system.

**"Reading everything means missing nothing."** Reading every type does not protect against late arrival. A Security posture activity can become queryable later than the feed's usual 1-minute indexing lag, with a `created_at` already in the past. A reader that only asks for newer activities, from a cursor or an advancing `created_at.gte`, never sees it, whether or not it filters. Add two re-reads: a 4-hour look-back window on every run, and a 15-day window once a day. Both drop any activity whose `id` is already stored.